**Right after we regenerated the secret on our Claude API organization webhook, a retry of an older event failed signature verification. Shouldn't it still carry the old signature?**

It shouldn't. From the moment you call `POST /v1/organizations/webhooks/{webhook_endpoint_id}/regenerate_signing_secret`, Anthropic signs every delivery with the new secret, and that includes retries of events first attempted earlier. The old signing secret stops working at once, with no period in which both are valid.

Take the new `signing_secret` from that response and load it into your receiver right away. Timing matters because Anthropic retries a failed delivery only a few times over a few minutes, then drops the event. Organization webhooks are a beta feature, so a raw HTTP request for a new secret needs the `anthropic-beta: webhooks-2026-10-07` header.